**Q: Computer use worked before. After changing the model to `claude-fable-5-2`, every request 400s. Why?**

Look at which version of the computer use tool your Claude API request declares. Claude Fable 5.2 rejects the earlier `computer_20251124` tool with a 400 on every platform except Amazon Bedrock. The replacement is `computer_toolset_20260801`, so switch your request to that toolset.

This is one of the breaking changes from Claude Fable 5.1 to Claude Fable 5.2, which explains why swapping only the model ID triggered it. The Bedrock exception can also hide the problem: a test of Claude Fable 5.2 with `computer_20251124` on Amazon Bedrock won't produce this 400, yet the same tool version fails on any other platform.